**Q: Top causes of wrong answers from analytics agents, per Anthropic?**

Anthropic's June 3, 2026 article "How Anthropic enables self-service data analytics with Claude" names three failure modes, which it says account for an overwhelming majority of inaccurate responses:

1. **Concept-to-entity ambiguity** (written "concept <> entity ambiguity"): the agent cannot choose the fields that best answer a question from among many viable options.
2. **Data staleness**: sources, business definitions and schemas change, so assets and agent knowledge start returning subtly wrong answers.
3. **Retrieval failure**: the right information may exist and be properly annotated, but the agent doesn't find it in a vast search space.